Anyone who wants to try an AWS/EKS platform in full before having an AWS account, and later install it, extend it with new environments, bring applications onto it, deploy to it and check plans, can find skills for those tasks in one Claude marketplace plugin. The plugin is named Eksplane, after the platform it serves, and its listing calls it "Eksplane for AWS".